**Fact-check: margin comments on a draft article about Claude**

> *Draft:* "Claude reads your prompt one word at a time."

Reword. A language model's smallest units are tokens, and these are not always whole words. A token can be a word, a subword, a character, or even a byte where Unicode is concerned.

> *Draft:* "Bigger tokens are simply better."

Half of the trade-off is missing. Larger tokens do improve data efficiency in pretraining and in inference, and they are used when possible. Smaller tokens have their own job: they let a model handle words that are uncommon or that it has never seen.

> *Draft:* "Count a document once and the number holds for every Claude model."

Incorrect. Claude Mythos Preview and Claude 4.7 and later models have a newer tokenizer that yields approximately 30 percent more tokens from the same text. A count from an earlier model understates what they will see.

> *Draft:* "Set the temperature to 0 and you get the same reply every time."

Remove this promise. Temperature controls the randomness of a model's predictions, but a value of 0 still leaves results short of fully deterministic. Two API calls with identical inputs might differ.

> *Draft:* "Anthropic trained Claude with feedback from people [citation needed]."

The claim stands, and it can be more precise. The technique is reinforcement learning from human feedback (RLHF), and Claude was trained with it to be a more helpful assistant. For the citation, link Anthropic's paper on RLHF: https://arxiv.org/abs/2204.05862.